# Troubleshooting a TypeScript MCP Chat Client

These entries apply to a Node client that connects Claude to Model Context Protocol (MCP) tools through the Messages API. The fixes match the TypeScript client in the "Build an MCP client" tutorial (2026-07-28).

## The API rejects the request that follows a tool call

Claude's `tool_use` blocks (its tool requests) and your `tool_result` blocks (the answers) must correspond, or the Messages API refuses the conversation. Confirm that the assistant message was stored unchanged, with its thinking blocks intact, and that a single user message answers every request in it.

## One result is missing when the server rejects a call

`callTool` throws a `ProtocolError` in that case, and a handler that only logs it leaves a `tool_use` unanswered. Supply a failed result, and rethrow anything else:

```typescript
if (!(error instanceof ProtocolError)) throw error;
toolResults.push({
  type: "tool_result",
  tool_use_id: toolUse.id,
  content: `Tool call ${toolUse.name} failed: ${error.message}`,
  is_error: true,
});
```

## Ctrl-D doesn't end the prompt

End of file on standard input does not make `rl.question()` from Node's `readline` reject. Abort it when the interface closes, and hand the signal to the question:

```typescript
const ac = new AbortController();
const onClose = () => ac.abort();
rl.on("close", onClose);
// inside the loop, within try/catch:
message = (await rl.question("\nQuery: ", { signal: ac.signal })).trim();
```

## Ctrl-C should stop the client immediately

In a terminal, readline intercepts Ctrl-C. Register a handler on the interface to exit right away:

```typescript
rl.on("SIGINT", () => process.exit(130));
```